# Decision guide for admins: GitHub, Slack and self-hosted controls in Claude Code 2.1.334

Match the goal to the control. Everything here arrived or changed in Claude Code 2.1.334 on December 1, 2026.

**You want to restrict which GitHub accounts can be linked.** Use the Git providers setting in Claude Code on the web. It lets Owners on Team and Enterprise plans limit which GitHub organizations and personal accounts can be linked to their organization. It is off by default, so an Owner has to turn it on.

**You are about to unlink a GitHub account.** Sort the scheduled tasks on its repositories by who runs them. Tasks run under Claude's agent identity are still turned off by unlinking. Members' own tasks are not, which was a change from earlier behavior.

**You want another Slack channel to have the same access.** In Claude Tag admin settings, open the menu on a Slack workspace or channel page and pick "Copy settings to…". It shares the access bundles attached there with other workspaces and channels.

**A workspace still depends on the earlier Claude in Slack app.** Where a workspace is not connected to Claude Tag, the release removed that app's remaining answers, for Pro and Max accounts too. Most people there get a notice instead.

**You run self-hosted environments.** The orchestrator accepts `--health-host 127.0.0.1` for its health and metrics pages. On the web, `/status` in your own sessions on such an environment shows the environment and machine names and IDs.